`enforcement_status[]` is an optional query parameter of List User Profiles (`GET /v1/user_profiles`), a beta endpoint of the Claude API. It narrows the listing to profiles whose `enforcement_status` field equals one of the values you supply. Four values are allowed: `unrestricted`, `pending`, `restricted` and `banned`. Repeating the parameter matches any of several statuses. The filter is rejected with `invalid_request_error` under the `user-profiles-2026-09-04` and earlier beta headers.

```
GET /v1/user_profiles?enforcement_status[]=restricted&enforcement_status[]=banned
```